**Leaving margin when choosing an agent spend cap**

Developers picking a spend cap for a Claude Managed Agents (beta) session should allow room above it. Each thread can add up to one model request's cost after the cap is crossed. Beyond that, tool calls from the response to that request are still executed, and any web searches and running time they involve are added to the list-priced total. The overshoot exists because the session budget limits the start of new work and does not halt at a precise figure.